**The `tool_order` grader in Claude Code plugin evals**

`tool_order` is one of the grader types (pass/fail checks) that `claude plugin eval` supports in Claude Code v2.1.269 or later. It has two options, `before` and `after`. Each one is either a plain tool name or an object of the form `{ tool, input_match }`, where `input_match` is a regex that narrows which calls count. The grader passes only when both tools were called and the first call matching `before` comes earlier than the first call matching `after`.

```markdown
---
type: tool_order
before: Grep
after: Read
---
```